**Q: How do I work out the monthly API credit for our lab's Claude Team plan? We're on the Scientists discount with a mix of seat types.**

Count $20 USD for each Standard seat and $100 USD for each Premium seat, add them up, and cap the result at $500 USD. The discount makes no difference here, because the discounted Team plans (Nonprofit and Scientists) are eligible at the same per-seat rates as regular Team.

Ten Standard seats and two Premium seats come to $200 + $200 = $400 USD a month. Fifteen Standard and three Premium would add up to $600, so that team receives $500 USD. The total arrives as one pooled balance in the linked Claude Console organization, not as separate per-person amounts.